**Before I hit publish in Tag Manager, can Claude review what's changing and help me undo it if things go wrong?**

The `gtm-publish-review` skill, in the Google Tag Manager Skills by PaidSync.ai plugin on the Claude marketplace, is meant for that moment. PaidSync's listing describes it as reviewing a Google Tag Manager change before it goes live and planning the way back, meaning a rollback. The review compares a workspace or version against the live version and sets out what it adds, removes or changes. It gives the risk of each item and includes a preview test. The listing also says the plugin's skills ask for your approval before any change.